A marketing operations lead likes the idea of having Claude draft a progress note from her work history. She wants to know whether the assistant might also edit or post something in her account while doing so.

The listing for the Find Your Great connector on the Claude marketplace answers directly. Find Your Great keeps a record of what a person worked on, decided and changed, and the connector exposes it to Claude through tools, the individual operations Claude can call. The listing states that there are 44 tools and that all 44 are read-only. It adds that the connector never writes to the user's account on behalf of an AI client. So she can ask, "Draft an impact update for my manager covering the last two weeks," and by the listing's account her Find Your Great data stays unmodified by the connector.